**`modelId` in the Boto3 `list_foundation_models` response**

`modelId` is the key that holds a model's base ID inside each entry of `response["modelSummaries"]`, the collection returned by `list_foundation_models` in Boto3, the AWS SDK for Python. Looping over it after a call with `byProvider="anthropic"` prints one base ID per Claude model available through Amazon Bedrock.

```python
import boto3

bedrock = boto3.client(service_name="bedrock")
response = bedrock.list_foundation_models(byProvider="anthropic")

for summary in response["modelSummaries"]:
    print(summary["modelId"])
```

These IDs carry no routing prefix such as `global.`, and in most AWS regions a request with an unprefixed ID fails with a 400 error.